A QA analyst has a few minutes before a release meeting and needs to report which parts of a new Zoom transcription feature actually work. She wants a handful of small tests rather than a full regression run.

The quick probes in the Scribe runbook, part of the partner-built Zoom plugin for Claude, give her four checks for Zoom Scribe. First, generation of the JWT, the signed authentication token, works locally. Second, this call succeeds with a known small file:

```
POST /aiservices/scribe/transcribe
```

Third, a batch submit, the mode for many files or long recordings, returns `201` with a `job_id`. Fourth, webhook signature verification works with the configured secret. She runs each one and reports the results separately, so the team can see whether token generation, single-file transcription, batch submission or webhook verification needs attention.